Starting work on a beekeeping advice tool, a solo developer wants a map of the ways to keep Claude from making things up before writing any prompts for the Claude API.

Anthropic's guidance on reducing hallucinations (factually wrong or context-inconsistent output) sorts seven techniques into two tiers.

Basic strategies:
1. Let Claude say "I don't know."
2. Ground answers in direct, word-for-word quotes.
3. Verify claims with citations.

Advanced techniques:
1. Chain-of-thought verification: review Claude's summarized reasoning.
2. Best-of-N verification: run one prompt several times and compare the outputs.
3. Iterative refinement: send outputs back in follow-up prompts for checking.
4. External knowledge restriction: confine Claude to the provided documents.

The developer can write the three basic strategies into the beekeeping prompt and draw on the four advanced ones as well. Together they lower hallucinations significantly without eliminating them, so critical information still needs validation.